An engineer builds a deck from her company's template, runs a file check, and sees errors she suspects were there before she started. File QA in the pptx skill of Anthropic's anthropics/skills GitHub repository has a form for each case:

```bash
python scripts/office/validate.py output.pptx                      # built from scratch
python scripts/office/validate.py output.pptx --original src.pptx  # built from a template
```

For a template-derived deck, the skill says always to pass `--original`. A template may contain parts that the XSD (the XML schema) rejects, so a bare run can report failures she never caused, and a genuine regression can hide among them. The flag baselines the schema and slide checks against the template, suppressing errors it already had.

The structural checks, covering relationships, content types and charts, ignore `--original`. They report template-inherited problems either way, so she should read those on their own merits.